**`/feedback` when an organization's policy turns it off**

`/feedback` in Claude Code can be turned off by an organization's policy, in which case a message is shown. Claude Code 2.1.302 (October 16, 2026) changed where that message sends people. It began pointing to GitHub issues, whereas the earlier wording had pointed to an organization admin.